**The three-answer limit for `repo/` classifiers**

A `repo/` classifier, meaning a custom Claude Approvals classifier defined under `.claude/classifiers/`, normally repeats its last answer once it has given three answers on the same diff. Two actions let it run again: pushing a commit that changes the diff, or merging a change to the classifier's definition or prompt. Claude Approvals is in public beta for organizations on Team and Enterprise plans.